**If our plugin sync job runs flat out, will it use up the allowance that our other Admin API automation depends on?**

No. The Plugins API for Claude Enterprise organizations has its own rate limits, kept separate from your organization's other Admin API limits. An organization gets 300 read requests per minute and 60 write requests per minute on the plugin endpoints.

What the sync job can crowd out is other Plugins API traffic. Both limits are counted across all of the organization's API keys, so a second script with a different key draws on the same 300 reads and 60 writes. A request over either limit gets `429 Too Many Requests` with a `retry-after` header stating how many seconds to wait.